**A cost that token counts do not show**

Adding up input and output tokens does not always give the full cost of a Claude API workload. When Claude runs code in a sandbox, the time that the container runs is charged hourly after a free monthly allowance is used up. At small scale it barely registers, but heavy use makes it a line worth tracking next to token spend. This charge belongs to the code execution tool, so a tokens-only comparison involving that tool leaves it out.